**Effects of a launcher that drops environment variables**

If some Claude Code features that should be off stay on in a Code session in Claude Desktop on 3P, or some "Always applied" keys never reach Claude Code, the organization's corporate launcher may be discarding the environment variables that Claude Desktop gave it. The launcher is expected to forward those variables to Claude Code. It is likewise expected to start the engine found at the path Claude Desktop supplies instead of a different Claude Code copy, which is a requirement of the launcher contract.